Agent view in Claude Code was used by early users to scale the number of concurrent sessions, according to Anthropic's May 11, 2026 announcement. In this pattern a developer dispatches several ideas at once, optionally pairing each one with a skill, and later returns to a list of pull requests that are ready for review.